**Does split metadata need a different verification than the connector setting?**

*Last quarter I set up a tunneled MCP server in Claude Enterprise with Tunnel OAuth configuration. This time we edited the two metadata documents instead. Same check?*

Yes, it's identical. **Tunnel OAuth configuration** keeps the endpoint URLs in a connector setting, while split metadata publishes them in the authorization server's metadata and the MCP server's `/.well-known/oauth-protected-resource`. After either one, open your own connector settings in claude.ai and connect the connector, using a device that can reach the authorization endpoint. Sign in, approve access, and look for the connector to show as connected.

One timing detail applies to split metadata. If the server already had a connector that didn't use Tunnel OAuth configuration, wait 5 minutes after the edits so that Claude reads the metadata again at the next sign-in.